Fact-checking at a history magazine means that Aisha asks narrow questions all day: a date, a founder, a single figure buried in a long article. She wants the precise detail and has no use for an overview of the whole text.

The Claude Cookbook notebook "Multi-document agents" (March 2, 2024) covers this kind of question with a `vector_tool`. The notebook uses LlamaIndex in Python with Claude Opus 5.5 (`claude-opus-5-5`) and gives each document its own `ReActAgent`, an agent that chooses between tools. The `vector_tool` wraps a query engine over that document's vector index:

```python
vector_index = VectorStoreIndex.from_documents(city_docs[wiki_title])
vector_query_engine = vector_index.as_query_engine()

QueryEngineTool(
    query_engine=vector_query_engine,
    metadata=ToolMetadata(
        name="vector_tool",
        description=(f"Useful for retrieving specific context from {wiki_title}"),
    ),
)
```

Specific factual lookups go to this tool. In the sample run, "Who and when was Houston founded?" was routed to the Houston agent, which called `vector_tool` and got back the founding date, August 30, 1836.